**Q: Would `git add .` plus a message like "add eval" be enough for what `/claude-api build-eval` produced?**

That skips two things. Committing an eval from the claude-api skill's `/claude-api build-eval` involves staging the files, writing the `.gitignore` lines, and using a commit message that names both the flow and the baseline score. For the recommended commit, the ignore lines are `**/traces/`, `report.html`, `state.json` and `trajectory/`. The flow is the `<flow>` in `.claude/hillclimb/<flow>/`, and the baseline score is the result of the full baseline run. "add eval" gives neither. An invented example that gives both is "Add eval for ticket-routing flow, baseline score 0.74".